**Glossary of planning terms for a Claude customer support chatbot**

These terms come up before any code is written for a support chatbot on the Claude API. The examples use the car insurance scenario from Anthropic's customer support agent guide.

**Ideal customer interaction.** An outline of how and when you expect a customer to interact with Claude. It is drafted first, because it helps determine the technical requirements of the solution.

**Task.** One distinct thing that Claude does inside a conversation. Support chat looks like a single interaction, but it wraps up several jobs, ranging from question answering to information retrieval to taking action on requests. Naming every task before you build ensures that you can prompt Claude for each one and evaluate it on each one.

**Interaction flowchart.** A drawing of the inflection points where a conversation can change course depending on what the user asks for. Some teams find it a helpful way to visualize the task breakdown. The breakdown itself shows the range of interactions that test cases have to account for.

**Conversation management.** The task of staying on topic and bringing off-topic questions back to relevant subjects. When a customer of the insurance bot asks about something unrelated to insurance or cars, Claude clarifies that it does not discuss unrelated topics and steers the customer back to car insurance.

**RAG (retrieval-augmented generation).** A kind of integration that the product information task might call for. To describe electric vehicle coverage, Claude must have the necessary information in its context, and that requirement might imply a RAG integration. Having the information in context is the firm requirement, while RAG is a possible consequence of it.